# How to check number consistency with ib-check-deck

These steps come from the `ib-check-deck` skill, the deck checker in the Pitch Agent plugin of Anthropic's `anthropics/financial-services` repository. They describe what Claude is instructed to do when reconciling figures in an investment banking presentation.

**Step 1: Extract the text.** Pull the text from every slide and record which slide each line came from, since every finding must cite its slides.

**Step 2: Write it to a file.** The skill reasons that a 30-slide deck is too much to hold reliably in working memory, so the text goes into a file that the number-checking script can process. The script expects markdown-like input with slide markers:

```
## Slide 1
[slide 1 text content]

## Slide 2
[slide 2 text content]
```

**Step 3: Run the script.**

```bash
python scripts/extract_numbers.py /tmp/deck_content.md --check
```

The script normalizes units, so $500M, $500MM and $500,000,000 all count as one number. It sorts values into categories such as revenue, EBITDA (earnings before interest, taxes, depreciation and amortization), multiples and margins. It then raises a flag when one metric category has conflicting values on different slides. According to the skill, this is "the part most likely to catch something a human missed on the fifth read-through."

**Step 4: Verify beyond the script's flags.** Three further checks remain:

- Calculations must be correct: totals sum, percentages add up, and growth rates match their endpoints.
- The deck should choose either $M or $MM and keep to it.
- Time periods must be aligned and explicitly labeled, whether fiscal year (FY), last twelve months (LTM) or quarterly.